**My Messages usage report stopped after a handful of days and says `"has_more": true`. Do I ask for `page=2`?**

No, the `page` parameter of Get Messages Usage Report takes a cursor, not a page number. When `has_more` is true, `next_page` holds an opaque token such as `page_MjAyNS0wNS0xNFQwMDowMDowMFo=`. Pass that value as `page` in your next request to the Claude API:

```bash
curl -G https://api.anthropic.com/v1/organizations/usage_report/messages \
    -H 'anthropic-version: 2026-10-21' \
    -H "Authorization: Bearer $ANTHROPIC_API_KEY" \
    -d 'starting_at=2024-10-30T23:58:27.427722Z' \
    -d 'page=page_MjAyNS0wNS0xNFQwMDowMDowMFo='
```

Repeat with each new cursor until `has_more` is false, at which point `next_page` is `null`. A page holds at most `limit` buckets, which defaults to 7 for one-day buckets. The endpoint is in the legacy Usage and Cost API; new integrations should use `GET /v1/organizations/analytics/usage` in the Usage and Cost Analytics API.